A sublease may say nothing about parking even though the list of details to extract asks for it. Anthropic's Python legal summarization example, which defaults to Claude Opus 5.6, prepares for that gap inside the prompt, and in the same line it rules out an opening lead-in ahead of the summary:

```text
If any information is not explicitly stated in the document, note it as "Not specified". Do not preamble.
```

The marker for missing information is therefore "Not specified", and the instruction that suppresses introductory text is "Do not preamble."